**`.agekey` versus `.agepub`: I inherited both files with our self-hosted Claude Managed Agents deployment. What is each one for, and should I regenerate them before upgrading?**

Together they form your backup key, and since you already have one, there's nothing to regenerate. These commands are only for operators with no backup key yet:

```bash
age-keygen -o cma-backup.agekey
age-keygen -y cma-backup.agekey > cma-backup.agepub
```

`cma-backup.agepub` is the public half. The backup command reads it to encrypt the database dump, so keep it in the directory you run that command from. `cma-backup.agekey` is the private half, and a restore is impossible without it. Store it somewhere separate from the backups themselves. Both files belong to the `age` encryption tool, which needs to be version 1.4.0 or later on the machine running the upgrade.